**Error C3668 in Zoom Windows SDK builds**

Error C3668 is the compiler message "method with override specifier 'override' did not override any base class methods". The Windows Meeting SDK build-errors guide of the Zoom plugin, kept in Anthropic's knowledge-work-plugins repository, names two causes. Either the method's signature is not an exact match for the base class method, or the method does not exist in the Zoom SDK interface at all. The second case is usually due to conditional compilation, where the SDK header declares a method only when a preprocessor symbol is defined.

```
Error C3668: method with override specifier 'override' did not override any base class methods
```